You can run the tool search tool, Claude's on-demand tool discovery feature, on these platforms:

- Claude API
- Claude Platform on AWS
- Amazon Bedrock
- Microsoft Foundry
- Claude Models on Google Cloud (Anthropic managed)
- Claude Models on Google Cloud (Google managed)

One condition applies to Amazon Bedrock (`bedrock-runtime`): tool search works there through the InvokeModel API and is not available through the Converse API.